**A valid signature doesn't identify the right MCP tunnel release**

Older signed releases of the Claude Enterprise MCP tunnel pass cosign's signature check too, which makes the registry the wrong place to look up what to deploy. The chart version and all three `sha256:` digests come from the MCP tunnel releases page, as does the replacement `--certificate-identity-regexp` value after any change of signing identity. One more mismatch needs attention: forward proxy images that were built on some other release need a rebuild on the one under verification.